**Enabling tool definitions inside tool results**

Client-side tool search depends on handing Claude discovered tools inside a tool result, the message block that answers one of Claude's tool calls. In the Claude Cookbook recipe "Tool search with embeddings," dated November 24, 2025, that capability is a beta switched on by a request header. Python SDK code adds this argument to its `messages.create` call:

```python
extra_headers={"anthropic-beta": "advanced-tool-use-2025-11-20"}
```

The header name is `anthropic-beta`, and the value that enables tool definitions in tool results is `advanced-tool-use-2025-11-20`. The recipe flags the line as IMPORTANT.